**If every GitHub Actions run can get an identity token, what decides which ones get into my Claude API account?**

Your federation rule makes that decision. In Workload Identity Federation (WIF), a workflow exchanges GitHub's signed identity token for a short-lived Anthropic access token, and the federation rule is the Anthropic-side resource that says which runs qualify. It does so by comparing claims, the fields inside the GitHub token. The `sub` claim holds the repository and trigger context, as in `repo:your-org/your-repo:ref:refs/heads/main`. A rule can also match further claims, such as `repository_owner` (for example `your-org`) and `ref` (for example `refs/heads/main`). Write those match conditions so that they cover only the workflow runs you mean to trust.